**Q: Why is `id` deprecated on delete responses in the Java SDK? What am I supposed to read instead?**

Read the field named after the resource. The Anthropic Java SDK deprecated the generic `id` in delete responses in favor of resource-named ID fields, rolling the change out over several releases:

- 3.22.0 (2026-12-14) added `skill_id`, `message_batch_id` and similar fields, plus `telemetry_destination_id` on the telemetry destination delete response.
- 3.25.0 (2026-12-18) added resource-named ID fields to Claude Tag delete responses.
- 3.26.0 (2026-12-21) extended them to more delete responses.

For example, after deleting a message batch, read `message_batch_id` rather than `id`.